Where to ask for help with a Claude skill depends on the kind of problem. A general technical question goes to the community forums on the Claude Developers Discord. A bug goes to GitHub Issues, written up with steps to reproduce, the error message and the name of the skill. Anthropic's skills guide points to the Issues page of the public repository that also holds Anthropic's own customizable skills: anthropics/skills, with bug reports filed at anthropics/skills/issues.